**Code review: an async test-running agent in Python**

The agent under review uses async tools on the Claude Messages API with `claude-opus-5-6`. It wants to answer slow calls with a running result, a `tool_result` with `status: "running"`, and send the outcome later. Its loop condition is:

```python
while stop_reason == "tool_use":
    ...
```

**Comment 1: the exit condition drops results.** Claude can tell the user that the tests have started and end its turn without calling a tool. The condition above becomes false, and the loop ends while the tests are still running. Testing for `end_turn` has the same flaw. Keep the loop alive while any call is running, wait for the outcome, and send it in a new `user` message:

```json
{ "role": "user", "content": [
  { "type": "tool_result", "tool_use_id": "toolu_01", "content": "227 passed, 1 failed: test_login" }
] }
```

**Comment 2: retries are at the default.** The loop sits in a `try` whose `finally` stops running jobs. With only 2 retries, a short overload ends the loop in seconds and takes the test run with it. Set `max_retries=10` on the client.

**Comment 3: the tests run through the bash tool.** Bash is an Anthropic-schema client tool, like the text editor, memory and computer use tools, and calls to those can't be async. Add a custom tool:

```json
{
  "name": "run_tests",
  "description": "Run the test suite of one package. A run takes minutes.",
  "input_schema": { "type": "object", "properties": { "package": { "type": "string" } }, "required": ["package"] }
}
```

Keep the definition in later requests, because a call can be async only while the request defines its custom tool.